**A paused search that never ran**

*Long research turn, web search enabled. The Claude API stopped with `pause_turn`, and the last block is a `server_tool_use` with no result. Should I scan for my own tools' calls and run them before continuing?*

There won't be any waiting. `pause_turn` means the API paused its server-side loop, and such a response may end on a server tool call that hasn't executed, but it never leaves a client `tool_use` block (a call your code runs) pending. Continue by sending the assistant content back unchanged, with the same tools in the request:

```python
messages.append({"role": "assistant", "content": response.content})
```

That is Python, and no user message follows it. If the request enables Resumable Messages, which are in beta, continue with the response's resumption token; omitting the token can return a 400 error.